**Four wrong readings of MCP tunnel behavior, corrected**

Each belief below concerns MCP tunnels on Claude Platform (research preview), where cloudflared connects outbound to the tunnel edge and a proxy passes requests to upstream MCP servers.

**"Any warning from cloudflared means the tunnel is broken."**
One familiar warning does not. When cloudflared mentions UDP receive buffer sizes, it is offering a QUIC tuning hint. The message is not an error, so it is not the explanation for an outage.

**"`tls handshake failed` points to my upstream MCP server."**
The line describes the other side of the proxy. Inner TLS runs from Anthropic to the proxy, and the proxy logs `tls handshake failed` when Anthropic rejects the proxy's certificate during that exchange. The investigation belongs on that certificate and the CA that signed it.

**"Entries in `allowed_ips` are added on top of the private ranges."**
With no allowlist, the proxy dials RFC1918 private addresses only. Defining `upstream.allowed_ips` discards that default and puts the new list in its place. Consider this configuration:

```yaml
upstream:
  allowed_ips:
    - 10.0.0.0/8
```

An upstream at a `192.168.x.x` address, acceptable before, is now outside the list. Every private range that an upstream MCP server uses has to be written out.

**"Allowing `0.0.0.0/0` is a harmless way to avoid maintaining the list."**
The address check is the proxy's defense against SSRF (server-side request forgery). An entry of `0.0.0.0/0` covers every IPv4 address and disables that defense completely. Avoid it outside local testing, and for a legitimate non-private upstream use the narrowest CIDR that covers the address.